`AnthropicAWS` is the Anthropic Python SDK's client for Claude Platform on AWS, and it is in beta. Its extra dependencies come from `pip install "anthropic[aws]"`. Supply the workspace ID in one of two ways: pass `workspace_id` to the constructor, or set the `ANTHROPIC_AWS_WORKSPACE_ID` environment variable. The `...` below stands for your workspace ID.

```python
from anthropic import AnthropicAWS

client = AnthropicAWS(workspace_id=...)
```